A newly appointed assistant principal is asked to lead next month's staff session on AI. He has barely used AI himself, so his plan is to grab a finished slide deck and read through it the night before.

That shortcut skips a step. Claude Academy does offer a ready-to-run workshop deck in its AI Fluency for pK-12 Train the Trainer kit, but the kit assumes the facilitator has already built their own AI fluency. Anyone who has not taken the main course, AI Fluency for pK-12 Educators, should start there first. For him the order is to complete AI Fluency for pK-12 Educators, which gives him the 4D Framework, the guardrails and the judgment to use AI well in his own practice, and then to take the Train the Trainer course and run the session.